**Before, during, between and after: a session timeline for Claude Managed Agents**

On Claude Managed Agents, Anthropic's hosted runtime, a session persists files, tool state and conversation across turns. Four notebooks in anthropics/claude-cookbooks fall at different points in a session's life.

**Before: defining the agent.** Data residency is set on the agent definition by pinning `model.inference_geo`, the topic of `CMA_pin_inference_geo.ipynb`. Besides showing where the pin is enforced, the notebook relates it to the workspace `allowed_inference_geos` policy and demonstrates a geography override for a single session with `agent_with_overrides`.

**During: steering across turns.** `CMA_orchestrate_issue_to_pr.ipynb` moves from issue to fix, PR, CI, review and merge using a mock `gh` CLI. A CI failure and a review comment arrive mid-chain, and the notebook teaches recovery from both along with multi-turn steering. Its sidebar swaps the file mount for a `github_repository` resource pointed at a real repo.

**Between: carrying memory forward.** A shopping agent in `CMA_remember_user_preferences.ipynb` recalls in a later session the preferences a customer revealed in the previous one. The mechanics are `memory_stores.create`, the `resources` attachment with per-attachment `instructions`, and inspecting or seeding memories from your own application. A brand-wide read-only store is combined with a per-customer read-write one.

**After: reviewing finished sessions.** `CMA_agent_security_review.ipynb` starts from a description of what each agent may do. Transcripts are produced from Managed Agents sessions, Messages API logs or Agent SDK logs, and rules in code flag what looks off. Each session is then reviewed by Claude in a dynamic workflow whose custom tool calls your code checks. The output is a ranked report with quoted evidence, and Parts 1 and 2 of the notebook run offline.